Forcing a particular tool works only for tools that Claude may call directly. With programmatic tool calling on the Claude API, where Claude's code invokes tools through code execution version `code_execution_20260120` or later, a request cannot compel the code to use one given tool. Selecting a tool that is callable only from code produces an HTTP 400 response of type `invalid_request_error`. The parameter involved is `tool_choice`, and any tool it names needs `"direct"` among its `allowed_callers`.